**Default Publishing value by Claude plan**

The **Publishing** setting, which controls whether members can publish plugins and skills to a Claude organization and whether requests wait for review, has a default that depends on the plan. The default applies if nobody in the organization has chosen a value. Team organizations default to **Open**. Enterprise organizations default to **Requires review**, though for some Enterprise organizations the default is **Open**.